**Pull request expectations in the anthropic-sdk-ruby CLAUDE.md**

The anthropic-sdk-ruby CLAUDE.md asks for one logical change per PR, made against the current default branch, with formatting-only churn in its own commit. A good description says what was wrong (a short before/after helps), what changed, and what gives confidence. That last part covers the failing-then-passing test, any manual verification, and what the sibling SDKs do when the change is visible on the wire. It also calls out behaviour changes and anything left unverified, such as having no mock server or no cloud credentials, rather than implying it passed.